**Do stopped installs matter when I compare CA fingerprints before cleaning up the wrong Claude Enterprise MCP tunnel? I planned to check just the running ones.**

Stopped installs count too. After correcting a tunnel domain or ID, print the certificate authority (CA) fingerprint of the install that you corrected and of every install on the wrong tunnel, running or stopped. Use each install's own name when you print its fingerprint.

If another install on the wrong tunnel prints the same fingerprint as yours, keep your CA on that tunnel. A revoked CA makes requests fail immediately for any install that still uses it, until an Owner adds it again or it is replaced. Research preview tunnels follow these steps only on release 3.0.0 or later.